**Before I send my first request to Claude Models on Google Cloud (Anthropic managed): do I have to decorate the model name somehow, with an `@` and a date, or a vendor prefix?**

Leave the name undecorated. Claude Models on Google Cloud (Anthropic managed) is the Anthropic-operated Claude API reached through a Google Cloud project, and it takes model IDs in exactly the form the Claude API uses:

```
claude-opus-5-6
claude-sonnet-5-6
```

Nothing goes in front of the ID, and no `@` date separator goes after it. If your code has a helper that rewrites model names for a cloud platform by adding a prefix or an `@` suffix, skip that helper for this platform and pass the Claude API ID through unchanged.